**Rivet SDK sample validation: ports in multi-module samples**

The Rivet SDK skill in the partner-built Zoom plugin for Claude checked its guidance against Zoom's Rivet sample repositories and recorded how they handle ports. In samples that run more than one Rivet module, every module uses its own unique port. The skill lists this among the lifecycle patterns that the samples confirmed, next to client instantiation, handler registration and startup.